Anthropic's article on how Slack builds human-agent teams recommends three practices for handoffs between agents and humans. Start the day with agent-built briefings, such as recaps, escalations, meeting prep and web roundups, with human review. Anchor the work in a shared channel where humans and agents triage together and humans lead prioritization. Make lightweight signals actionable: in Slack Chief Product Officer Jaime DeLanghe's channel, an emoji reaction adds an item to the list and an agent picks up the task.